# Decision guide: ending access to Claude Enterprise, for one person or for everyone

The right action depends on who should lose access and whether they will need it again.

**One person, who will be back.** Set the member's tier to "No seat assigned" in **Organization settings > Members**. This option suspends their use of Claude but keeps their membership in the organization, which makes it a good match for a contractor or a teammate who needs Claude only now and then. They cannot use Claude until someone assigns them a seat again, and in the meantime they do not count toward the seat limit.

**One person, who is leaving.** Remove the member from the organization. Their seat becomes available for someone else, while the total seat allocation and the bill stay the same.

**The whole organization, on a self-serve Enterprise plan.** Cancel the plan from **Organization settings > Billing**. An Owner or Primary Owner can do this. Access does not stop on the day of cancellation: it continues until the current annual billing cycle ends, which is when the cancellation takes effect.

**The whole organization, on a sales-assisted Enterprise plan.** Cancellation is handled as a conversation. Reach out to your Anthropic Contact or to the Anthropic Sales team to discuss it.

| Goal | Action |
| --- | --- |
| Pause one member | "No seat assigned" under **Tier** |
| Take one member out | Remove them from the organization |
| End a self-serve plan | Owner or Primary Owner cancels in Billing |
| End a sales-assisted plan | Anthropic Contact or Sales team |